When a feature is left out of a founder's first agent version, "not yet" is meant to come with "here's exactly how, in v1". The deferral carries one of three tags (not-possible, needs-credential or out-of-scope) and is written down immediately with what, why deferred and how, under a numbered version such as v1 or v2. The result reads as a series of planned releases. Anthropic's launch-your-agent skill, which builds on Claude Managed Agents, instructs Claude to keep this record in NEXT-DIRECTIONS.md.